**New to the Python Agent SDK. How do I get my agent's output checked against a JSON structure that I define?**

Use structured output validation, which you configure through the `output_format` field of `ClaudeAgentOptions`. The field takes a plain `dict` with two keys, and neither is optional. `type` has to be the string `"json_schema"`, and `schema` holds the JSON Schema definition that the output is validated against. Passing your schema directly as the value of `output_format`, without the wrapping dict, doesn't match the expected shape.

```python
from claude_agent_sdk import ClaudeAgentOptions

options = ClaudeAgentOptions(
    output_format={
        "type": "json_schema",
        "schema": {...},  # Your JSON Schema definition
    },
)
```

Replace `{...}` with your own schema before running the code.